If a task needs someone to type a password, scroll through a pager or click in a window, Claude cannot complete it through an application's shell session. Programs that wait on stdin, `less` and `vim` among them, are unsupported there, and graphical applications are excluded because the session works only at the command line. These two restrictions, no interactive commands and no GUI, are limitations of the bash tool in the Claude API.